**Q: Most of our decisions happen in DMs and people's personal docs. It works fine for us. Surely an AI agent on the team will pick things up anyway?**

Probably not well. Claude Academy's course "Building Effective Human-Agent Teams" warns that agents will have trouble staying current when the bulk of a team's work sits in private documents and direct messages. For that reason, the first readiness check before you bring agents into the team's work is whether the material that people and agents need is open and searchable. If a project's deadline moved in a DM between two colleagues, for example, an agent working on that project is likely to struggle to keep up with the change. Look at where your work lives before the agents arrive.